**Rust: `CallError::Api` matches every Claude API error response. How do I split out 429s, 4xx and 5xx?**

Add match guards. Since the first arm that matches wins, order them from narrowest to widest. Here `err` is a `CallError` from Anthropic's Rust SDK:

```rust
use anthropic::error::ErrorCode;
use anthropic::{ApiErrorKind, CallError};

match err {
    CallError::Api(error)
        if error.error_code() == Some(&ErrorCode::EnforcedSpendLimitReached) => { /* spend cap */ }
    CallError::Api(error) if error.kind() == ApiErrorKind::RateLimit => { /* 429 */ }
    CallError::Api(error) if error.is_client_error() => { /* 4xx */ }
    CallError::Api(error) if error.is_server_error() => { /* 5xx */ }
    _ => { /* anything else */ }
}
```

`error_code()` picks out one error code, which names a specific cause; `ErrorCode` comes from `anthropic::error`. `kind()` identifies one HTTP status. `is_client_error()` holds for every 4xx, and `is_server_error()` holds for every 5xx, such as 500, 504 and 529.